**Claude Tag analytics page: no per-person view?**

*Looked at the Claude Tag analytics page. Channels, yes. People, no. Am I missing a filter?*

You aren't missing one. The page at `claude.ai/analytics/claude-tag` shows Claude Tag spend by channel and by kind of work, and it does not break spend out by user. Spend by user comes from the cost endpoint of the Usage and Cost Analytics API, `GET /v1/organizations/analytics/cost`, grouped by `claude_tag_user_id`. That endpoint is in beta and requires the `anthropic-beta: analytics-usage-cost-2026-08-24` header on every request. It is available to organizations on a Claude Enterprise plan and needs an API key with the `read:analytics` scope, which only the primary owner can create.